Files, connected data and conversations, both inputs and outputs, stay out of Anthropic's model training by default when they come from a Claude Team or Enterprise account. A conversation leaves that default if a staff member rates a response thumbs-up or thumbs-down, because the rating sends it to Anthropic, where it may be used to improve Claude. An organization that wants to allow or prevent this asks an Owner, who can switch the user feedback setting on or off.